A team on the Claude API may want a signal at both ends of a key interruption: when a customer-managed encryption key (CMEK) has been disabled or Anthropic's access to it withdrawn, and later when the key is functioning once more. The feature that can deliver an event for each of these moments is organization webhooks, which is in beta. Silence doesn't prove that the key is untouched, because there are situations where no encryption key event is sent.